Operators who want Prometheus alerting for a Claude Code self-hosted environment (public beta, Team and Enterprise plans) can begin from Anthropic's sample rules instead of writing their own from nothing. The numbers in those rules are only initial values, and they should be adjusted to the size of the fleet and its SLOs. Rules for the runner, which executes cloud sessions on your hosts, sit in a group named `claude-code-self-hosted-runner`. Rules for the orchestrator, the optional process that starts runners when sessions queue, sit in `claude-code-self-hosted-orchestrator`.